**`inference_geo` for Claude Managed Agents**

`inference_geo` controls where model inference runs for a Claude Managed Agents agent, making it the agent's data residency setting. It belongs inside the `model` object and is set when the agent is created. The agent's value is not fixed for every session, because a single session can override it. This control has been available since August 7, 2026.